Jonas, a front-end engineer, has been hand-drawing thumbnails for every card layout he thinks Claude might suggest and matching them to option names. The matching breaks whenever Claude proposes something new.

The TypeScript Claude Agent SDK can have Claude produce the mockups itself. Claude asks clarifying questions through the `AskUserQuestion` tool, which triggers the `canUseTool` callback. Passing `previewFormat: "html"` under `toolConfig.askUserQuestion` adds HTML previews to the options:

```typescript
import { query } from "@anthropic-ai/claude-agent-sdk";

for await (const message of query({
  prompt: "Help me choose a card layout",
  options: {
    toolConfig: {
      askUserQuestion: { previewFormat: "html" }
    },
    canUseTool: async (toolName, input) => {
      // input.questions[].options[].preview is an HTML string or undefined
      return { behavior: "allow", updatedInput: input };
    }
  }
})) {
  // ...
}
```

Inside the callback, Jonas reads `input.questions[].options[].preview`. Each value is either an HTML string or `undefined`, so he renders it only when it is present.